# How to make on-demand Claude Code runners shut down

In a Claude Code self-hosted environment (public beta on Team and Enterprise plans), the orchestrator's `spawn-runner` hook starts a runner by submitting a workload, such as a Kubernetes Job or a VM. That runner does not exit by default when its session's turn finishes, so the workload goes on running. Have the hook pass runner flags, then clean up the workload.

**Step 1. Release idle sessions.** Give every runner the hook starts `--release-idle-session-min 30`. After 30 idle minutes the runner releases its session and exits 0. The user's next message resumes the session, but any work it hadn't pushed is gone. If the session left processes running, you can hold the session for them.

**Step 2. Add a hard limit.** Give every runner `--kill-session-after-min 480` too. It caps each session at that many minutes and catches sessions that don't count as idle. Choose a number above your longest expected session.

```bash
claude self-hosted-runner \
  --environment-secret-file /path/to/work-order-jwt \
  --base-dir '<writable-dir>' \
  --capacity 1 \
  --release-idle-session-min 30 \
  --kill-session-after-min 480
```

**Step 3. Retire unused standbys.** Standby runners are the ones the hook starts for pre-warming requests, ahead of any particular session. Pass them `--exit-if-unused-min 60`, and a standby that never takes a session exits after 60 minutes. With `--min-idle` set, a replacement follows unless that standby was surplus, so keep the value well above boot time.

**Step 4. Remove the workload when the runner exits.** On Kubernetes, set `ttlSecondsAfterFinished` on the Job. On a VM, have the start script delete the VM afterwards.

The values 30, 480 and 60 are examples to adjust for your sessions.